**Q: Does the 3-statement-model skill cap the use of carried-forward losses at 80% of pre-tax earnings? I recall that being the rule it follows.**

Yes. In Anthropic's 3-statement-model skill, from the financial-services repository, net operating loss (NOL) utilization must be at most 80% of earnings before tax (EBT), which the skill describes as the post-2017 federal limitation. The NOL schedule has further checks. Beginning NOL is zero in Year 1 for a newly formed business, and NOL is generated only when EBT is below zero. The schedule's deferred tax asset must tie to the one on the balance sheet. The NOL balance cannot go negative, since no more can be used than is available. Tax expense is zero when taxable income is zero or less.